**Which tool parameters to keep out of headers**

Passwords, API keys, tokens and personally identifiable information (PII) do not belong in mirrored HTTP headers, because logging systems, proxies and load balancers along the path can see whatever those headers hold. For Model Context Protocol (MCP) servers on the Streamable HTTP transport, SEP-2243 (created 2026-02-04, now Final) phrases this as a SHOULD NOT, and pairs it with a SHOULD to tell users in documentation which parameters end up as headers. The schema annotation that developers should leave off such sensitive parameters is `x-mcp-header`.